A value that an admin chose with Claude Desktop users in mind can also limit a developer working in the terminal, or change what data is collected from that developer. This happens because Claude Code, when signed in to an organization through the Enterprise Admin Console, follows some of the same fields as Claude Desktop. The first setup step, ahead of turning on sign-in from Claude Code, is to review those saved values. They are found under **Organization settings > Desktop 3P**.